`page.rotate(90)` in pypdf rotates a page 90 degrees clockwise, as shown in Anthropic's `pdf` skill (`skills/pdf/SKILL.md`, anthropics/skills repository). The example takes `reader.pages[0]` from a `PdfReader`, rotates it, adds the rotated page to a `PdfWriter` with `add_page`, and writes the result to a new file, `rotated.pdf`.

```python
from pypdf import PdfReader, PdfWriter

reader = PdfReader("input.pdf")
writer = PdfWriter()

page = reader.pages[0]
page.rotate(90)  # Rotate 90 degrees clockwise
writer.add_page(page)

with open("rotated.pdf", "wb") as output:
    writer.write(output)
```